The text box at the bottom of a developer's terminal has turned into a question. He is attached to a Claude Managed Agents session with `ant beta:sessions connect <session-id>` from the `ant` CLI, and his newsletter agent wants to run a tool against the wrong mailing list.

This is the approval prompt. A tool call waits for approval under `always_ask`, or under `auto` when there is no determination. The input line then reads **Allow tool call?** and offers three choices: **Yes**, **No**, and **No, and tell the agent why**.

The CLI sends his answer as a `user.tool_confirmation` event. The third choice fits this case: he types a reason such as "use the test list instead", and the CLI includes that text as `deny_message`. Answering is possible only while the connection is writable; it is read-only for a session that is `terminated` or archived.